**Q: I fixed a typo in one tool description and lost my whole Claude prompt cache, conversation history included. Bug?**

That's the designed behavior. Claude's prompt cache is built as a prefix in a fixed order: `tools` → `system` → `messages`. Each level builds on the ones before it, so a change invalidates its own level plus everything that comes later.

Tools come first. Editing a tool definition, whether its name, its description or its parameters, invalidates the tools cache, the system cache and the messages cache together. By the same logic, editing the system prompt leaves the tools cache valid while invalidating system and messages. During a conversation, keep the tools and top-level system prompt as you first sent them so the cached prefix continues to match.